**I'm trying to picture how the pieces of the Zoom plugin's Redis-cached S2S OAuth example fit together. What sits on top of what?**

The S2S (Server-to-Server) OAuth with Redis example in the Zoom plugin, a partner-built Claude plugin in Anthropic's knowledge-work-plugins repository, lays out four layers in a fixed order. First comes the Express app. Second is the `tokenCheck` middleware, which handles token management automatically. Third is the Redis cache, which uses TTL-based expiration, meaning that the stored token disappears once its time to live runs out. Last are the protected Zoom API routes.

A request therefore passes through `tokenCheck`, which consults Redis, before any handler that calls the Zoom API gets to run.